To test a configuration change, a developer on a construction-estimating tool reopens the session that has been pricing a warehouse project since Monday. The lead agent was just updated to allow big background jobs, yet in this session it still only hands tasks to its listed helpers. The developer suspects the update failed.

The old session's behavior is expected. In Claude Managed Agents (beta), changing an agent's `multiagent` type with `agents.update()`, here from `coordinator` to `multiagent_20261001`, does not touch existing sessions. They keep the old `multiagent` block, and the `coordinator` type can't start workflow runs.

A fair test needs a session created after the update. With the Python SDK, including the budget that sessions with workflows need (`"2500"` is cents, so $25):

```python
session = client.beta.sessions.create(
    agent=estimator.id, environment_id=env.id,
    budget={"type": "limit", "max_list_cost": {"amount": "2500", "currency": "USD"}},
)
```